**Q: Before I build dashboard filters on the Claude Enterprise cost report, what do the breakdown values actually look like?**

These are sample values from a result row of the legacy endpoint `GET /v1/organizations/analytics/cost_report`, trimmed to eight dimension fields:

```json
{
  "claude_tag_category": "dm",
  "context_window": "0-200k",
  "cost_type": "code_execution",
  "inference_geo": "global",
  "model": "claude-opus-5-5",
  "product": "chat",
  "speed": "fast",
  "token_type": "cache_creation.ephemeral_1h_input_tokens"
}
```

Read it as a guide to spelling, not as a realistic row. A field is null unless its dimension is in `group_by[]`, and `token_type` is populated only when `cost_type=tokens`. The `dm` category means direct messages with Claude Tag, which is Claude in Slack. You need a Claude Enterprise plan and an API key with the `read:analytics` scope. For a new dashboard integration, use `GET /v1/organizations/analytics/cost` instead.